The Anthropic Python SDK is the library that lets Python applications call the Claude API. It handles both synchronous and asynchronous operations and can stream responses. The SDK also has integrations for five cloud offerings: Amazon Bedrock, Claude Platform on AWS, Claude Models on Google Cloud (Anthropic managed), Claude Models on Google Cloud (Google managed), and Microsoft Foundry.